**5MB and 10MB: which surface each limit belonged to**

Ten megabytes was the larger of two upload ceilings given in a test question's expected answer, and it applied to files uploaded on claude.ai. The smaller ceiling, 5MB, applied to files uploaded through the Claude API. A file of 8MB would thus have fit the claude.ai limit while exceeding the API one. Both numbers are historical: they were recorded in the evaluation of the Claude Cookbook's RAG (retrieval augmented generation) guide, dated July 2, 2024, and reflect Claude's documentation of that period.